**Q: I've packaged plenty of apps, but what's the right install context for the Claude Desktop `.msix` in a Claude for Government rollout? Per user or per machine?**

Install it machine-wide. You have two ways to do that on Windows. The first is to have your management system, for example Intune or Configuration Manager, provision the package for all users from the system account. The second is to provision it yourself from an elevated PowerShell session, using the `Add-AppxProvisionedPackage` cmdlet or the equivalent DISM command. The package registers a Windows service used by Cowork, the agentic workspace in Claude Desktop, which is why an install run by a standard user fails.